**Review of a draft MCP Working Group request**

This review checks an invented draft against SEP-1302 (created 2025-08-05, Final), the historical record of how Model Context Protocol (MCP) Working Groups were formalized. Later changes are not reflected in that proposal.

```
Post to: #community-moderators
Facilitator(s): Dana
Maintainer(s): still searching, request on hold until found
Interest/use cases: raised by two server authors, not by an Interest Group
First Issue/PR/SEP: none yet
```

**Channel: change it.** Creation starts with the template in the #wg-ig-group-creation Discord channel. #community-moderators is private and is where the vote takes place.

**Facilitator: fine.** Dana takes the informal role of shepherding or speaking for the group. She shares responsibility with any Maintainers for organizing it to meet expectations.

**Maintainer: remove the hold.** A Maintainer officially represents the MCP steering group, and not every group needs one. The template marks the field optional.

**Use cases: origin is acceptable.** An Interest Group, MCP's discussion-oriented group type, is the ideal origin, but the explanation can come from anywhere. The draft should still describe the use cases themselves.

**First Issue/PR/SEP: fill it in.** The template asks for the first item that the group intends to procure. The examples given for Working Groups, which are Registry, Inspector, Tool Filtering and Server Identity, show the kind of concrete subject involved. Tracked work also matters after approval, because a Working Group is retired when it goes at least a month with no work-in-progress Issue or PR. The other retirement triggers are completing all the Issues and PRs it intends to pursue, and a decision by community moderators or core+ maintainers that it is not meeting expectations.